When the quoting agent at a moving company stops for a dispatcher's decision, a chat alert should describe the job. The developer searched the incoming notification for session details and found little more than a type and an identifier.

That is by design in Claude Managed Agents webhooks, which are in beta on the Claude API and Claude Platform on AWS. Events carry the `type` and `id`, not the full object, so that retries don't deliver stale data. The relevant type is `session.status_idled`, sent when the agent awaits input. After `event` has been verified with `client.beta.webhooks.unwrap()`, the Python handler fetches the session and passes it to the app's own `notify_user` function:

```python
if event.data.type == "session.status_idled":
    session = client.beta.sessions.retrieve(event.data.id)
    notify_user(session)
return "", 204
```

The empty 204 is enough, as any `2xx` acknowledges the event. With async tools, a call can wait while the session stays `running`, and this event might not fire.